**I created this Claude Tag credential myself months ago, so I know how it's set up. Can my script push the new secret without looking at anything first?**

Look first. Someone else might have changed the credential's hosts or settings since you created it. Before rotating a secret through the Claude Tag API (in beta, Claude Enterprise plan only), read the credential and check both:

```bash
curl \
  "https://api.anthropic.com/v1/organizations/claude_tag/bundles/$BUNDLE_ID/credentials/$CREDENTIAL_ID" \
  -H "x-api-key: $ANTHROPIC_API_KEY" \
  -H "anthropic-version: 2026-10-21" \
  -H "anthropic-beta: experimental-claude-tag-2026-10-21"
```

This `GET /bundles/{bundle_id}/credentials/{id}` request returns the credential without its secret, and it needs a key with the `read:claude_tag` scope. The hosts matter because Agent Proxy adds the credential to Claude's requests to the listed hosts. Once they look right, send the new secret with a `POST` to the same URL.